**Q: Which header names are off limits when I add my own to Inference hooks verdict requests?**

Claude Enterprise Inference hooks let you attach static custom request headers to the verdict requests sent to your AI security server, and their names must not collide with these reserved groups:

- request-framing headers, such as `Content-*` and `Host`
- proxy and cookie headers
- client-address headers, such as `X-Forwarded-*`
- the `webhook-*` signature headers
- any name with the `X-Anthropic-*` prefix

Beyond avoiding that list, a name must consist of standard HTTP token characters and use `-` where you might otherwise write `_`. For example, write `X-Gateway-Token` and not `X_Gateway_Token`. Values have a separate rule: printable ASCII only.